**The spend order after the reserve**

The spend order governs a measured latency search (an eval comparison of many speed changes on the Claude API) when the budget left after reserving the final re-run can't cover the plan. Spending stops wherever the budget runs out:

1. Single-request, log and count measurements, with caching first.
2. The quick first pass over model configurations (combinations of model, effort and thinking).
3. The first full pass of configurations still in.
4. Their later passes.
5. Changes measured alone on the eval, ranked by expected saving.
6. Combinations, meaning sets of changes switched on together.